**Annotated listing: counting a PDF's tokens with the Anthropic Python SDK**

The listing below asks the Claude token counting endpoint how many input tokens a PDF and a short instruction would use on Claude Opus 5.6.

```python
import base64
import anthropic

client = anthropic.Anthropic()

with open("/path/to/document.pdf", "rb") as pdf_file:  # (1)
    pdf_base64 = base64.standard_b64encode(pdf_file.read()).decode("utf-8")  # (2)

response = client.messages.count_tokens(
    model="claude-opus-5-6",
    messages=[
        {
            "role": "user",
            "content": [
                {
                    "type": "document",
                    "source": {
                        "type": "base64",  # (3)
                        "media_type": "application/pdf",
                        "data": pdf_base64,
                    },
                },
                {"type": "text", "text": "Please summarize this document."},
            ],
        }
    ],
)

print(response.json())  # (4)
```

1. Mode `"rb"` reads the file as raw bytes.
2. `base64.standard_b64encode` encodes those bytes, and `.decode("utf-8")` turns the result into the string that goes in `data`.
3. Base64 is the form in which this endpoint takes a PDF. A `document` block whose source type is `url` or `file` is accepted by the Messages API, but token counting answers it with an `invalid_request_error`. The encoded PDF must also satisfy the same PDF requirements that the Messages API applies.
4. The output is one total for the document and the text together, for example `{ "input_tokens": 2188 }`. It is an estimate, and the value depends on the PDF.

One common extension concerns prompt caching, the feature that lowers cost and latency on repeated prompts by caching their prefixes. If the production request carries `cache_control` blocks, they may stay in the copy sent for counting. They trigger nothing there, however: the endpoint computes its estimate without caching logic, and counting a large PDF does not place it in the cache. Caching takes place only when a message is actually created.